**The `budget_exceeded` error type in Claude Desktop**

`budget_exceeded` is an error `type` that Claude Desktop 20.24353.0 or later recognizes on a `429` or `400` response from an LLM gateway. Both conditions have to hold: the error's `type` is `budget_exceeded`, and its message says "budget exceeded". The Code tab then shows **Spend limit reached**, and the Claude tab shows **Stopped by a limit**.